Late in an incident, Kofi needs a tunnel's secret from a bare terminal, with his team's usual tooling unavailable. He isn't sure what to put in the request body.

Nothing goes there. For his team's existing integration, the Claude Admin API's Reveal Tunnel Token endpoint is called with an empty `POST`:

```bash
curl https://api.anthropic.com/v1/organizations/tunnels/$TUNNEL_ID/reveal_token \
    -X POST \
    -H 'Content-Length: 0' \
    -H 'anthropic-version: 2026-10-21' \
    -H 'anthropic-beta: mcp-tunnels-2026-05-19' \
    -H "Authorization: Bearer $ANTHROPIC_API_KEY"
```

He sets `TUNNEL_ID` to the MCP tunnel's ID and `ANTHROPIC_API_KEY` to his credential. `Content-Length: 0` declares the empty body. A 200 response carries the connection token in `tunnel_token`.

The endpoint is deprecated. This beta header and the `org:manage_tunnels` scope keep working for existing integrations during the migration window, and removal follows. New integrations should use `/v1/tunnels` on the Claude API.